**Decision guide: choosing a skill for a Google AI visibility question**

This guide matches four situations to skills in AEO & AI Overview Optimizer, the Automations.app plugin listed in the Claude plugin marketplace. The skill descriptions follow the plugin's listing.

**The problem is specific, but its type is unclear.** Use `aio-diagnosis-triage`. Instead of guessing ranking fixes, it takes a particular AEO or Google AI Overview visibility problem and prioritizes it as an eligibility, relevance, accuracy, measurement or business-outcome investigation.

**Search Console numbers disagree with one another.** Use `aio-aggregation-reconciliation`. It handles mismatched Search Console generative AI totals across chart, page, country, device and date, and it reconciles them by stating four kinds of scope explicitly: canonical, aggregation, row-limit and date.

**An AI-generated statement may not match what it links to.** Use `aio-attribution-verification`. The input is a captured AI Overview or AI Mode statement, and the audit asks whether the linked evidence actually supports it. Four cases stay separate throughout: citation, mention, omission and inaccurate attribution.

**The question is whether the site takes part as intended.** Use `aio-inclusion-control-review`. It begins with the site's intended participation in Google Search generative AI features and maps that intent to property-level inclusion evidence, inheritance and risks. The mapping also includes a decision that is reversible and reviewed by the owner.

| Situation | Skill |
|---|---|
| Unclassified visibility problem | `aio-diagnosis-triage` |
| Mismatched totals | `aio-aggregation-reconciliation` |
| Doubtful support for a statement | `aio-attribution-verification` |
| Participation decision | `aio-inclusion-control-review` |